`disableRemotePreviewScripts` is a managed setting that turns off scripts in HTML files users open in Claude Desktop's SSH and WSL (Windows Subsystem for Linux) sessions, while external browsing stays on. Desktop doesn't read the key from the remote machine or the WSL distribution. It accepts the JSON boolean `true` and ignores the string `"true"`. The Browser pane needs Claude Desktop v5.1231.0 or later, and the file pane needs v7.37095.0 or later.

```json
{ "disableRemotePreviewScripts": true }
```